**I'm streaming from the Claude API, and everything flows until Claude calls my file-writing tool. Then the stream goes silent for minutes. My little weather tool never does this. Is the connection hanging?**

What you describe matches the default behavior. The Claude API buffers and validates each tool-input parameter before it emits any `input_json_delta` event for it. Those events carry the fragments of a tool call's input on the stream.

With a small input like `{"location": "Paris"}`, the wait is invisible. With a file body, a code block or a document, nothing arrives until the whole parameter has been generated, and a 20K-token parameter means a multi-minute silent gap. Setting `eager_input_streaming: true` on the file-writing tool turns the buffering off for that tool, at the cost of the validation guarantee.